**Q: Did Classmethod actually ship more code with Claude Code? I remember its merged pull requests going from about 108 to 165.**

Your numbers match what was reported. According to Anthropic's customer story on the Japanese cloud integrator Classmethod, code contributions shipped to production increased with Claude Code from 108 merged pull requests in January to 165 in May-June. A merged pull request is a proposed code change that has been accepted into the codebase, so the count tracks work that was delivered. The story says this rise enabled the team to deliver features and fixes faster. Note the periods as they were stated: the first figure is for January and the second is labeled May-June.